# Reference Guide: The Skills in the Claude for Nonprofits Plugin

The Claude for Nonprofits plugin is a package of skills and integrations from Anthropic. A skill here is a ready-made capability for a kind of nonprofit work, such as hiring or donor relations. About 30 nonprofits in Anthropic's design partner circle helped build the plugin, and it arrives pre-installed for every verified nonprofit. It has 14 skills, grouped into four areas.

**Knowing your organization**
- A map of where the organization's records live
- The organization's voice guide
- Answers from its AI policy

**Marketing**
- Campaign planning
- Content review
- Decks

**Your team**
- Job posts and interview guides
- New-hire onboarding
- HR policy answers
- Board recruitment

**Fundraising**
- Funder and grant research
- Proposal writing
- Grant reporting
- Donor and funder relations

**Related products for office files**

Anthropic also offers nonprofits ways to use Claude inside everyday documents. Claude for Microsoft 365 runs in Excel, Word and PowerPoint, where a program budget can become a board deck or a grant report draft can become a finished document. Claude for Google Workspace brings Claude into Docs, Sheets and Slides, where a team can build grant budgets, draft appeals and update board slides.